A reply from Claude that refers to something previously posted in the Slack channel is the sign that setup succeeded. To produce that signal, ask Claude, with a tag, any brief question about what the channel has been working on lately. If Claude answers in the channel and uses earlier content in doing so, Claude Tag is working there.